**I'm new to a risk desk and was told an agent could write our morning commentary. What would it actually read, and what would it hand back?**

Anthropic's guide "The AI investment firm" describes this as its daily risk commentary use case. Each morning, the agent reads positions, sensitivities and market data. It also reads the results of the firm's coded checks against three things: its risk limits, its investment guidelines and its concentration limits. From those inputs it produces an explanation of what changed, broken out by desk and by asset class. It flags positions that are close to a limit, and it drafts the sign-off commentary. The draft goes to the risk managers, who review it before signing off.